**Q: Wouldn't it be safest to let Claude Sonnet 5.5 reason freely in one request and then send a follow-up request that converts the answer to JSON?**

It works, but it's expensive. In testing on reasoning tasks, splitting the job into one request for the answer and another for the JSON produced high answer accuracy and high JSON compliance. Cost and latency were both very high.

A single request has good options. With structured outputs and adaptive thinking on Claude Sonnet 5.5, `xhigh` effort gives the highest accuracy on these tasks. At `high` effort, ending the system prompt with `Think the problem through before you answer.` brings accuracy close to that for a modest increase in output tokens.